Amazon ECR and AWS CodeArtifact each have a limit on the hosts in an AWS connection's **Allowed hosts** in Claude Tag's federated agent access (current behavior, may change). Docker can't log in to an ECR registry, because Agent Proxy, which puts the connection's credential on covered requests, replaces the registry password with an AWS signature. Package managers such as npm and pip can't use CodeArtifact, because Agent Proxy replaces their CodeArtifact token with an AWS signature.